Priya, a platform engineer at a logistics firm, has a script that checks one certificate on one tunnel before each deployment. She already stores both IDs in her configuration and wants a single call that returns just that record.

The Get Tunnel Certificate endpoint of the Claude API does this. It belongs to the Tunnels API and fetches one tunnel certificate, meaning a CA certificate attached to a tunnel, by its ID:

```
GET /v1/tunnels/{tunnel_id}/certificates/{certificate_id}
```

Priya substitutes her stored tunnel ID and certificate ID into the path and sends the request to `https://api.anthropic.com`. Because the Tunnels API is in research preview, she must include the header `anthropic-beta: mcp-tunnels-2026-06-22`. She also notes in the script's comments that the API may change without a deprecation period.